**Add certificate: who uses it, where, and with which file**

**Add certificate** puts a certificate authority (CA) on a Claude Enterprise MCP tunnel. It is on the tunnel's page, which an Owner or Primary Owner opens from **Organization settings > Tunnels** (https://claude.ai/admin-settings/tunnels) in claude.ai. The file to add is `ca.crt`, and it must come from a CA that is dedicated to the tunnel and meets the CA certificate requirements. Send the Owner that file, and keep the CA key secret.